A developer on an IT helpdesk product builds a timeline of when each Claude Managed Agents session stopped to wait for a technician. She records the time from the header of each incoming notification. Entries that needed a second delivery look a minute or two late.

She is reading `webhook-timestamp`, which Managed Agents webhooks re-stamp on every delivery attempt. That header times the attempt. The re-stamping has a purpose: the SDK's `client.beta.webhooks.unwrap()` rejects payloads more than about five minutes old, and a new stamp keeps retries from failing that freshness check.

The moment the event occurred is in the payload's `created_at` field:

```json
{
  "type": "event",
  "id": "whe_9d5c1f7e...",
  "created_at": "2026-03-18T14:05:22Z"
}
```

This excerpt omits the envelope's `data` object. Her timeline should use `created_at`, and the headers should go to `unwrap()` untouched for verification.